**Q: Checking my understanding: tax-season-organizer labels amounts with the business's own currency code, but treats the 600-dollar contractor cutoff as a US rule?**

Yes on both counts. The tax-season-organizer skill in Anthropic's Small Business plugin has Claude express every amount in its output in the business's currency code. The USD 600 line, the payment level at which a contractor becomes a candidate for a 1099-NEC in year-end 1099 prep, comes from US law, and Claude is told to name it as US law. The skill's own sample output follows the currency-code pattern: "Estimated Q2 payment due June 16: USD X — see full breakdown below".